**Worked example: recording a lot-priced bid**

Suppose the `supplier-quote-request` skill of the claude-for-manufacturing plugin ingests a response to a request package that asked for several quantity breaks, meaning the order quantities to be priced. For one break the supplier wrote "$240 per lot of up to 100 pcs". For another it wrote no price. The plugin's supplier-bid contract decides what the record holds.

1. **Every requested break gets an entry.** The `breaks` list has one object per break the package asked for, so the unpriced break is present too, with `unit_price` null.
2. **The lot price is not divided.** A bid that quoted a lot price has no unit price on the record. The same holds for a range. The supplier's words go verbatim into `as_quoted`:

```
breaks[].unit_price: null
breaks[].as_quoted:  "$240 per lot of up to 100 pcs"
```

3. **Lead times keep their unit and start event.** A first-article lead time is stored as stated, for instance "5 working days from receipt of parts", and the production lead time is handled the same way.
4. **Currency comes only from the bid.** The `currency` field holds the ISO code as stated. Where none is stated it is null, and the supplier's country is never used to guess it.
5. **Gaps are named.** Under the plugin's `absent-is-not-zero.md` rule, whatever the supplier left out is null and listed in `fields_missing`. It is never entered as zero, as a default or as "probably included."

Since mandated fields are absent, `fields_missing` is not empty and `conformance` reads `off_format` rather than `conforming`. Once the skill drafts a restatement request for the buyer to send, `restatement_requested` becomes true. That value means the request was drafted, not that it was sent.